A property-management company asked its agent to check which maintenance tickets were still open on a vendor's portal. Afterwards two tickets showed as updated, and no one had been asked to confirm anything.

Both surprises follow from how Claude Managed Agents (beta) behaves with `unrestricted` networking. The agent's `bash` tool, which runs shell commands in the cloud sandbox, can send any kind of request: it can post data, submit a form, call an API or run a script that alters records. On some sites, merely fetching a URL changes data.

No approval step appeared because the agent toolset's permission policy, the setting that decides whether a tool call runs without approval, defaults to `always_allow`.

The developer can switch the environment to `limited` networking with an explicit host list, and consider changing the `bash` policy to `always_ask` or `auto`. An allowed host still accepts any request, since access is granted by host, not by operation.